An account's title line alone is not enough when a system, such as a custodian, also reports who the owners are and what roles they hold. Each owner is then shown next to the registration as owner, joint tenant or trustee, and the reporting system is identified by name. Once any one system has supplied the value, no pending marker for a different system is added. Anthropic's Claude for Financial Advisors plugin applies these rules to the Actual titling / beneficiary column of the comparison table in its estate-and-tax-brief skill.